**We're an AWS shop. What details about our S3 bucket does Claude's External Storage need? Also, if the create call accepts my region, I'm safe, yes?**

For an Amazon S3 bucket, the `provider_config` object in the Claude API's Create External Storage request (beta, header `anthropic-beta: efs-2026-10-01`) has four fields: `type` set to `"aws"`, `account_id` holding the 12-digit ID of the AWS account that owns the bucket, `bucket_name` without `s3://`, and `region`, the bucket's AWS region.

```json
{
  "provider_config": {
    "type": "aws",
    "account_id": "111122223333",
    "bucket_name": "acme-safety-retention",
    "region": "us-east-1"
  }
}
```

Acceptance at creation isn't a guarantee. The storage starts as `pending_configuration` and is verified at activation, and activating it fails if Anthropic can't use buckets in that region.